`small-business/shared/document-format.md` is a shared file in Anthropic's Small Business plugin, kept in the GitHub repository anthropics/knowledge-work-plugins. It sets one plugin-wide document format preference, along with a default and an override. Its scope is the skills that give the business owner a document meant to leave the conversation, such as a proposal, a job post or a hiring packet. Dashboards, call sheets and anything read once and acted on inside chat fall outside it. Those outputs keep following the delivery rule in `shared/artifact-style.md`, which this file does not change.